An IT administrator, Gareth, sees staff clicking links on an internal page and a terminal window appearing on their screens. He wants to know what connects a browser click to a local program.

These are Claude Code deep links. Their `claude-cli://` prefix is a custom URL scheme that Claude Code registers with the operating system, much as `mailto:` links open an email client. A click sets off four steps. The browser or app passes the URL to the operating system. The operating system recognizes the prefix and starts Claude Code on that machine. A new terminal window opens in the directory the link specified, with the link's prompt text already in the input box. The user then reads the prompt, edits it if they wish, and presses Enter to send it.